Some responses add 1.1 times their tokens' list price to the Claude Code session cost. This happens for Claude API responses billed at the 1.1× data residency rate, and the multiplier applies to those responses' tokens. The adjusted amount matters in three places: the session cost in `/usage`, the cost field of the status line, which displays an identical total, and the amount counted toward `--max-budget-usd`.